**Enterprise-managed step-up in the MCP Inspector**

Enterprise-managed step-up authorization in the MCP Inspector re-mints silently and shows no prompt. Step-up is the process that runs when a request needs scopes the current token does not carry. Enterprise-managed authorization is a per-server option, `oauth.enterpriseManaged`, under which the Inspector signs you in at the enterprise identity provider configured in Client Settings. For such a server, the CLI's usual `Proceed with step-up authorization? [y/N]` question does not appear.